# Timeline: Interactive Connectors in Claude, 2026

**Earlier in 2026.** Anthropic launched interactive connectors, which brought a small live view of outside tools into Claude. These connectors run on MCP Apps, an open extension to the Model Context Protocol (MCP). During this period, MCP Apps in Claude mainly appeared as interactive views within the conversation.

**November 10, 2026: the product change.** Anthropic announced that partners could now embed their apps directly in Claude, letting a user and Claude work in one tool on one screen with no tab switching. The small live view grew into the whole tool: where a connector supports it, the user can open the tool beside the conversation or expand it to full screen, and can ask Claude to make changes in it directly.

**November 10, 2026: the developer change.** Claude added support for more of the MCP Apps extension, such as app tools, along with embedded sites. As a result, a developer's full app can run inside Claude. Anthropic released support for these capabilities in public preview for developers, who could begin building with them that day.

**November 10, 2026: the first tools.** Anthropic said it was starting with a small group of tools from its directory. The group included Asana, Canva, Carta, Dropbox, monday.com, Smartsheet, Vercel and Webflow.

**In progress at the announcement.** According to Anthropic, Figma, Harvey and Shopify were also building integrations, and the company encouraged other developers to do the same.